"We gave it 10,000 tokens to reason with, so which setting equals 10,000?" asks a C# developer who is moving a concert-venue seating optimizer from Claude Opus 4.6 to Claude Opus 5.6.

The old number came from extended thinking, where `BudgetTokens` fixed a thinking budget. The new request uses adaptive thinking, in which Claude determines how much to reason, and the control for thinking depth becomes effort. In C# and Go it is `OutputConfig.Effort`, in Java and PHP `outputConfig.effort`, and otherwise `output_config.effort`.

The developer should not translate the budget into a level. Effort guides thinking depth without guaranteeing a token count. The sound procedure on the Claude API is to begin with the recommended effort levels, run the team's own evaluations, such as a set of past seating problems, at several levels, and compare the results.